Catching up on a busy channel, tracking down one item along with its origin, converting a conversation into a concrete starting point, and handing off ongoing work are all possible without connecting a single tool. Claude handles these jobs using what the channel already holds: its messages, its files and its discussion. They are the no-setup tasks of Claude Tag, and trying them first shows what Claude already understands about a team's work.